`BetaFederationRule` is the object that the Claude API's beta Update Federation Rule endpoint returns. It represents an authorization rule binding an external OIDC identity to Anthropic. The rule evaluates its match conditions and mints an OAuth access token for the resolved target. Each token is scoped to a single workspace where the rule is enabled; when the rule is enabled for more than one, the caller chooses the workspace at exchange time.